Code that copies every parameter from a normal turn into a summarization call can end up with a request the Claude API refuses. Settings that shape a reply are pointless when the output is a summary, so the API turns away `stop_sequences`, `output_config.format`, and any `tool_choice` whose type is `tool` or `any`. Separately, `context_management` has to be stripped, as it can't be combined with this feature on a single request. In C# and Go the names are `StopSequences`, `OutputConfig.Format`, `ToolChoice` and `ContextManagement`. The feature is on-demand compaction, in beta under `compact-2026-09-04`.